**Getting a prompt when a shell command goes unjudged**

In Claude Desktop 19.39161.1 or later on Claude Platform on AWS, the provider reviews shell commands from **Manual** mode sessions in the Claude tab, and some commands come back with no verdict. Left at the default, such a command executes, unless Claude refuses it because something in the request, such as excessive length, blocked the review. An administrator who wants the user consulted before the command runs sets `Bash` to `"ask"` in `builtinToolPolicy`, the setting that governs this case.